Someone who wants to run organic social media accounts from inside Claude can look in the Claude marketplace for a plugin built on Windsor.ai. The listing says it lets users publish posts and manage their social presence through Windsor.ai, across networks such as Instagram, Threads and LinkedIn company pages. The plugin's name is Windsor.ai for Social Media.